Having connected her shoe store's chatbot workspace to Claude, Beatriz stares at an empty message box, unsure what kind of thing to ask first.

The Chatbase plugin listing in the Claude marketplace offers four example requests for its official MCP server, each tied to a different job:

- "Find the questions my agent couldn't answer this week and turn the top ones into Q&A."
- "Rank today's leads as hot, warm or cold."
- "Our return window is now 45 days, not 30: update my agent."
- "Write this week's support report for leadership."

The first closes gaps in the agent's knowledge, the second sorts captured leads, the third keeps the agent current after a policy change, and the fourth produces a weekly report. Beatriz can adapt any of them in plain language, for instance by putting her own store's return window into the third.